The `commands` array in a Claude Code plugin's manifest, the `plugin.json` file, is where a categorized command structure is configured. A categorized structure uses several directories for different command types, and each directory is listed as an entry in the array. The plugin-structure skill's `component-patterns.md` reference shows this configuration for core, administrative and workflow commands:

```json
{
  "commands": [
    "./commands",
    "./admin-commands",
    "./workflow-commands"
  ]
}
```